`client.beta.sessions.resources.delete()` detaches a file from a running Claude Managed Agents (beta) session in the Python SDK. Its first argument is the resource ID, which the session resources API returned when the file was added or listed, and the session is passed as the keyword `session_id`. Underneath, it calls `DELETE /v1/sessions/{session_id}/resources/{resource_id}`; the CLI form is `ant beta:sessions:resources delete`.

```python
client.beta.sessions.resources.delete(resource.id, session_id=session.id)
```